Grace is writing a validator for saved transcripts from a newsroom research tool. It currently accepts any tool name and any ID, and she wants tighter checks for server tool calls such as web searches. In the Claude API's beta Messages endpoint these calls appear as `server_tool_use` blocks (`BetaServerToolUseBlockParam`). The `id` must match `^srvtoolu_[a-zA-Z0-9_]+$`, so it always starts with `srvtoolu_`, and `input` is a map. The `name` is one of eight values: `advisor`, `web_search`, `web_fetch`, `code_execution`, `bash_code_execution`, `text_editor_code_execution`, `tool_search_tool_regex` or `tool_search_tool_bm25`. Her validator should treat `cache_control` and `caller` as optional. An ordinary `tool_use` block is looser, with a `name` of 1 to 200 characters and an `id` matching `^[a-zA-Z0-9_-]+$`, so she keeps the two rule sets separate.